**Decision guide: a standard Claude API tier or a conversation with sales**

Rate limits determine how many requests you can make to the Claude API, and they depend on your usage tier.

| Situation | Fit |
| --- | --- |
| You are getting started | Start tier, with entry-level limits |
| Your application is growing | Build tier, with increased limits |
| You run production workloads | Scale tier, with the highest standard limits |
| You need more than Scale allows | Contact Anthropic's sales team |

**Does a higher tier lower the price?** No. All the standard usage tiers pay the listed model pricing. What changes between Start, Build and Scale is the rate limit.

**When is a discount possible?** High-volume users might be offered volume discounts, which are negotiated case by case. Academic and research discounts might be available too.

**What can an enterprise customer arrange?** The options are custom rate limits, volume discounts, dedicated support and custom terms. To discuss them, email sales@anthropic.com or contact sales from the Claude Console.

**How is payment handled?** Charges reflect what you actually used in the month, and every payment is in USD. Credit card and invoicing options both exist, and the Claude Console is where usage can be tracked.

**What can reduce spending with no negotiation?** Apply prompt caching to repeated context, send non-time-sensitive tasks through the Batch API, and monitor token consumption for optimization opportunities.